A tool's structured output in Model Context Protocol (MCP) version 2026-07-28 does not have to be a JSON object. An array, a string, a number, a boolean or null is equally valid, provided the value conforms to the tool's `outputSchema` when the tool has one. A server that returns such a value from a `tools/call` invocation places it in the `CallToolResult`, separate from the unstructured `content` array, in the optional field `structuredContent`.